**Questions and answers: zoomed crops in the pdf skill's form-filling instructions**

*When does Claude locate a field by eye?*
The pdf skill's FORMS.md, in the anthropics/skills repository, uses visual measurement for whole scanned forms under Approach B (Visual Estimation). It also applies it to individual fields. When a field shows up in the PDF page images but is not in form_structure.json, the output of structure extraction, Claude uses visual analysis for that specific field. FORMS.md calls this the Hybrid Approach, and it borrows zoom refinement from Approach B.

*What is a zoomed crop?*
It is a small region cut from a page image around a field's estimated position, made with ImageMagick:

```bash
magick <page_image> -crop <width>x<height>+<x>+<y> +repage <crop_output.png>
```

*How are its position and size chosen?*
Claude subtracts padding from the rough estimate to get `<x>, <y>`, the top-left corner of the region. For `<width>, <height>`, it takes the field area and adds roughly 50px of padding on each side.

*Does every field need its own crop?*
Every field needs refining, but FORMS.md says to group nearby fields into single crops when possible.

*What does Claude look for in the cropped image?*
FORMS.md names three things to identify. The first is the exact pixel where the entry area begins, after the label. The second is where the entry area ends, before the next field or the edge. The third is the top and bottom of the entry line or box.